Editing a Claude profile or switching it to private may not clear what other apps already display, since they may hold on to an earlier preview of the shared link. What they keep can include your name, your username, counts of views and artifacts, as many as two artifacts, and a chosen avatar, though never an uploaded photo. That content makes up the link preview of a public Claude profile, a feature in beta on Ultra plans.